**Retrospective: revisiting a model choice after adding streaming to a Claude support chatbot**

*This is an illustrative scenario.*

**Background.** A team building a support chatbot on the Claude API compared two models. They preferred the more advanced one but set it aside because of its higher base latency. At that time their chat window stayed empty until the whole answer had been generated, and their answers about policy coverage tended to run long.

**What changed.** The team implemented streaming, in which the customer receives the answer progressively. The work touched three places:

1. The call to Claude moved to the Anthropic Streaming API.
2. The team's own HTTP service began sending responses to the client with Server-Sent Events (SSE), which allow real-time streaming from server to client and make interaction with an LLM feel smooth.
3. The front end was set up to handle text that arrives in chunks.

**What the team had missed.** Their comparison had measured the time until a complete answer existed. Streaming acts on a different quantity, the perceived response time. Customers can begin reading the opening of a lengthy reply while Claude generates the remainder, and this can improve engagement and satisfaction.

**Consequence for the model decision.** Progressive display mitigates the impact of longer processing times. In some cases that is enough to make a more advanced model with higher base latency practical. The qualifier matters: it holds in some cases and is no guarantee. The team therefore reopened the comparison and tried both models in the streaming interface before deciding.